To find out whether an advisor consultation went wrong, look inside the assistant content, because the Messages API request still succeeds when it does. With the Claude API's beta advisor tool, the executor model that asked the advisor model for guidance is told about the failure and keeps working unadvised. The sign of failure is in the `advisor_tool_result` block, where `content` holds a type of `advisor_tool_result_error` and a code such as `overloaded`:

```json
{"type": "advisor_tool_result_error", "error_code": "overloaded"}
```